**Recurring runs that stop after one failure**

One run fails after a model's retirement, and no further sessions start. That pattern in the Claude Managed Agents beta indicates a scheduled deployment still tied to an agent version that uses the retired model. Updating the agent alone doesn't resolve it, since deployments hold on to the old version. The deployment itself has to be moved to the agent version that carries the new model.